Engineers at a weather-data company keep a wiki table of the logins that let Claude reach internal services from Slack. It is edited by hand and is always out of date. A developer wants the table to refresh itself.

Those logins are credentials in a Claude Tag Bundle, and the Activity Feed has four events for them:

| Event | Trigger |
| --- | --- |
| `ccr_agent_proxy_credential_created` | A credential is added |
| `ccr_agent_proxy_credential_updated` | Its name, hosts, or `auth` change |
| `ccr_agent_proxy_credential_rotated` | Its secret is replaced outside the API |
| `ccr_agent_proxy_credential_deleted` | It is deleted |

The refresh job adds, edits and removes rows from these events. The rotated event concerns replacements made outside the Claude Tag API, since replacing a secret is one of the changes whose events differ between the API and claude.ai. Recording requires the Compliance API to be on. The Claude Tag API is a Claude Enterprise-only beta.